An analyst presses Ctrl-C on a satellite-imagery command-line assistant while two regions are still being processed, and wants to pick up the same conversation tomorrow.

With async tools on the Messages API, calls answered as `"running"` should be closed out when the loop exits. A Python `finally` block does it, using the application's own helpers:

```python
try:
    run_loop()
finally:
    unsent = take_finished(0)  # final results of finished calls
    for tool_use_id in running:
        unsent.append({"type": "tool_result", "tool_use_id": tool_use_id,
                       "content": f"{regions[tool_use_id]}: This tool call was stopped before it finished. Its outcome is unknown.",
                       "status": "failed"})
    running.clear()
    stop.set()  # a threading.Event that the work watches
    executor.shutdown(wait=False, cancel_futures=True)
    if unsent:
        add_results(unsent)  # into messages
```

Here `running` and `regions` are keyed by `tool_use` id, and `executor` is a `ThreadPoolExecutor`. The block sends no request. Its results matter if the conversation is sent again later, so save `messages` there, even if the loop failed.